Covering all of January 2026 in a project activity range means naming February 1 as the end, because the end day itself is not included. The window can stretch at most 366 days past its start and cannot end after today. With no end given, today is used, resolved once at the first page so that later pages cover the same window. On the beta Claude API endpoint Get Project Usage (Claude Enterprise, `read:analytics`), this UTC YYYY-MM-DD value is `ending_date`, accepted only alongside `starting_date`.

```
GET /v1/organizations/analytics/projects?starting_date=2026-01-01&ending_date=2026-02-01
```